The `return` statement of a tool's `run` function, and not `throw`, is how an image of a failure reaches the model in the Anthropic TypeScript SDK. An error result may hold only a string or text blocks, and the Claude API rejects anything else, so an image can't go inside a `ToolError` (the SDK's class for reporting tool errors). In this fragment, `renderChart` is application code that supplies a base64 PNG.

```typescript
// inside the tool's async run function
const result = await renderChart(input.data);
if (result.error) {
  return [
    {
      type: "image",
      source: { type: "base64", data: result.screenshot, media_type: "image/png" }
    }
  ];
}
```